Migrating Claude Desktop on 3P from Amazon Bedrock to Claude Platform on AWS means swapping every Bedrock model ID for a Claude API one (`claude-sonnet-5-5` is an example) and granting a reused role the IAM policy that Claude Platform on AWS uses for AWS sign-in. That policy allows inference and token counting on the workspace ARN plus two STS web identity token actions. The key names for AWS sign-in and profiles are shared by both providers, which is why a Claude Platform on AWS configuration contains names with `Bedrock`, like `inferenceBedrockSsoRoleName`.